The model picker stays on the fallback model for the rest of the conversation after an automatic switch away from Claude Fable 5.2, Fable 5.1, or Fable 5. The fallback model is the Claude model that answered when Fable's safeguards blocked a request. A user can switch back to Fable from the picker at any time. If the original request is still part of the conversation, though, the same safeguards may cause another fallback. Editing the previous message before retrying often helps.